**I heard the MCP Governance Working Group has to obtain a Code of Conduct trends report or it misses its goals. True?**

Not quite. The report is a stretch goal in the charter of the Model Context Protocol Governance Working Group: it is tracked, but it is not required for "success". The goal is for the group to receive an aggregated, anonymised Code of Conduct trend report from the formalised Code of Conduct handling body, and for that report to inform policy revision. The report would come from that handling body, since handling individual Code of Conduct incidents is out of scope for the Governance Working Group. The group's role covers drafting, revising and maintaining the Code of Conduct text.